Imagine a new job that will give Claude a team's repositories in Slack by attaching a Bundle, Claude Tag's named set of access. The destination channel or workspace has to be set up beforehand. Places that are not set up have no API ID, and the attach request does not set a channel up. Because the job makes changes, its Enterprise Admin API key, stored in `ANTHROPIC_API_KEY`, needs the `write:claude_tag` scope, and any reads need `read:claude_tag`. These requirements add to the general prerequisites of the Claude Tag API, a beta that only Claude Enterprise organizations can use.